`underlying_model` is a config setting in anthropics/commerce-agents that names the Claude id behind an opaque `model` value. A `model` holding no Claude id, for instance a Bedrock profile ARN or a gateway alias, counts as an earlier model, meaning one before the Claude 5.5 models. When the model behind such a value is a later one, the deployment guide says to set `underlying_model` to its id, such as `claude-sonnet-5-5`. The merchant config's `analysis_model` is handled differently and is read from its own id.